**Briefing: uses of meeting quality monitoring and the threshold for poor quality in the Zoom plugin**

**Reference version.** The Zoom plugin for Claude has a guide to service quality monitoring on Windows, which gives Zoom Windows Meeting SDK v6.7.2.26830 as its basis.

**Purposes.** Five uses are listed in the guide. An application can alert users when their connection quality falls, and it can adapt by reducing video resolution automatically under poor quality. Developers can log quality metrics to troubleshoot problems or track them for meeting analytics. A bot's health can also be monitored, making sure that its connection is stable before processing.

**The quality scale.** The SDK's quality methods return a value from this enum:

```cpp
enum ConnectionQuality {
    Conn_Quality_Unknown,    // Unknown connection status
    Conn_Quality_Very_Bad,   // Very poor quality
    Conn_Quality_Bad,        // Poor quality
    Conn_Quality_Not_Good,   // Not good quality
    Conn_Quality_Normal,     // Normal quality
    Conn_Quality_Good,       // Good quality
    Conn_Quality_Excellent,  // Excellent quality
};
```

**Where the line is drawn.** The guide's example class, `QualityMonitor`, regards any value that is `<= Conn_Quality_Bad` as poor. Given the order of the enum, `Conn_Quality_Very_Bad` and `Conn_Quality_Unknown` also satisfy that comparison, while `Conn_Quality_Not_Good` does not.

**How warnings are split.** The class's `CheckQuality()` method judges video and audio independently. It prints "[!] Video quality issues detected" if either sent or received video is poor, and "[!] Audio quality issues detected" if either audio direction is poor. A single call can print neither message, one of them or both.